**Q: My contacts and projects change every few months. How does the productivity plugin decide what stays in CLAUDE.md and what moves out?**

The memory-management skill in Anthropic's productivity plugin uses promotion and demotion between its two tiers: `CLAUDE.md`, the hot cache, and the `memory/` directory, the full storage.

Claude is told to promote a term or person to `CLAUDE.md` when it is used frequently or is part of active work. It is told to demote an item, so that it lives only in `memory/`, in three cases: a project is completed, a person is no longer a frequent contact, or a term is rarely used. According to the skill, this keeps `CLAUDE.md` fresh and relevant.